**Single-workspace pairing in a Slack Enterprise Grid: default access**

A single-workspace pairing connects one workspace of a Slack Enterprise Grid to Claude Tag and, by default, opens Claude to two groups under your Claude organization. Members of the paired workspace can use Claude in channels belonging to that workspace alone, whether or not they have a Claude account, and this covers members who also belong to other Grid workspaces. People from unpaired workspaces can reach Claude in a channel shared with your workspace, subject to certain conditions. Limiting Claude to people in your Claude organization requires restricting who can use Claude.